An admin screen for a language flashcard app shows one row per deck-building run, with two buttons: "Inspect" and "Remove". The developer is hunting for two separate endpoints to put behind them.

In Claude Managed Agents each run is a session, and both buttons use one URL, `https://api.anthropic.com/v1/sessions/$SESSION_ID`. The HTTP method picks the operation: `GET` returns the session's details, and `DELETE` deletes the session. Neither request has a body, and both send the common headers, including the beta header.

```bash
HEADERS=(
  -H "Content-Type: application/json"
  -H "x-api-key: $ANTHROPIC_API_KEY"
  -H "anthropic-version: 2026-10-21"
  -H "anthropic-beta: managed-agents-2026-04-01"
)

# Inspect
curl https://api.anthropic.com/v1/sessions/$SESSION_ID "${HEADERS[@]}"

# Remove
curl -X DELETE https://api.anthropic.com/v1/sessions/$SESSION_ID "${HEADERS[@]}"
```

The only difference between the two cURL commands is `-X DELETE`.